# How to check feature coverage before moving Claude Code to a third-party provider

Claude Code enables certain features through feature flags fetched from Anthropic, and some deployments skip the fetch. Work through these steps before switching.

**1. Decide whether your sessions will fetch flags.** They won't on a third-party provider such as Amazon Bedrock, Claude Platform on AWS, Google Cloud's Agent Platform, or Microsoft Foundry, unless a host platform embedding Claude Code sets `CLAUDE_CODE_PROVIDER_MANAGED_BY_HOST`. Claude apps gateway sessions skip the fetch too, as do sessions the VS Code extension starts while VS Code's telemetry setting is off.

**2. List the commands your team runs.** Without the fetch, these are unavailable: `claude import` and `/import`, `/skill-doctor` and its report in the `/plugin` **Stats** tab, `/big-bets`, `/claude-approvals`, `/eval-builder`, `/access`, `/project`, `/tags`, ultrareview, `/notifications` and previews through `showNotificationPreviews`, and `/restart` on Pro, Max, and Ultra plans. `/ship` and `/steward` are an exception on a third-party provider or in a Claude apps gateway session with v2.1.331 or later.

**3. Check the advisor tool.** It needs the fetch, except with v2.1.300 or later on Claude Platform on AWS or Claude Models on Google Cloud (Anthropic managed). On the Anthropic API, setting `CLAUDE_CODE_ENABLE_DEPRECATED_ADVISOR=1` keeps it usable.

**4. Review your MCP use.** MCP events, `claude mcp add --web`, and file transfers to a connector from a local session stop working. MCP tasks can't be used outside an interactive terminal session or from a subagent. Skills from MCP servers require v2.1.347 or later on a cloud provider where an administrator turned them on.